**What a Cobrowse token records**

A token for a Zoom Cobrowse session records six things. Three are strings: a unique user identifier goes in `user_id`, the display name in `user_name`, and the developer's SDK Key in `app_key`. Three are numbers: the role goes in `role_type` (1 for a customer, 2 for an agent), the issued-at timestamp in `iat`, and the expiration timestamp in `exp`. Together these fields form the JWT payload of the Zoom Cobrowse SDK, as the Zoom plugin's Cobrowse authorization reference defines it.